A consulting partner is tired of AI drafts that need heavy rework before a client can see them, and she asks how anyone measures first-draft quality. Anthropic uses two measures for deliverable creation: GDPval-AA, which assesses Claude on complex knowledge work, and its own Real-World Finance evaluation. In its February 5, 2026 finance article, Anthropic said that with Claude Opus 4.6, structured outputs like spreadsheets and presentations came out right more often on the first pass. To show this, it placed first-pass outputs from Claude Opus 4.5 and Claude Opus 4.6 side by side on a commercial due diligence task evaluating a potential acquisition. Anthropic said that kind of work would typically take a senior analyst two to three weeks.